A nightly job that Dana maintains ran twice after a scheduler hiccup, and it sent the same connector approval both times. She wants to know whether the second run failed or changed anything.

Approve Connector Request in the Claude Admin API is accepted while the Connector Request, the object gathering members' requests for one directory connector, has status `pending` or `approved`. Dana's first run moved it from `pending` to `approved`. The second run was also accepted. When the request is already `approved` and the organization still has the Connector, the call enables nothing and only removes any Connector Request Block, the setting that keeps members from asking for the connector.

A `denied` request is different: it returns `400` with `connector_request_denied`. All of this belongs to the beta Connectors API, available to Claude Enterprise organizations but not to Claude Platform (Claude Console) organizations or those with HIPAA readiness enabled.